**How do the sandbox pods in self-hosted Claude Managed Agents come to trust the dispatcher over TLS? Is there a cert I have to make?**

Yes, you generate one. In a Kubernetes install (access through your Anthropic account team), the dispatcher, which gives each session its sandbox pod, serves the certificate, and the sandboxes trust it. It uses an EC P-384 key and lasts 825 days. With the `cma` namespace in place, run:

```bash
(umask 077 && openssl req -x509 -newkey ec -pkeyopt ec_paramgen_curve:P-384 -pkeyopt ec_param_enc:named_curve -nodes -days 825 \
  -subj "/CN=cma-dispatcher.cma.svc" \
  -addext "subjectAltName=DNS:cma-dispatcher.cma.svc,DNS:cma-dispatcher.cma.svc.cluster.local" \
  -keyout tls.key -out tls.crt)
kubectl -n cma create secret tls cma-dispatcher-tls --cert=tls.crt --key=tls.key --dry-run=client -o yaml | kubectl apply -f - &&
kubectl -n cma create configmap cma-dispatcher-ca --from-file=ca.crt=tls.crt --dry-run=client -o yaml | kubectl apply -f - && rm -f tls.key
```

The certificate lands in the TLS Secret `cma-dispatcher-tls` and, as `ca.crt`, in the ConfigMap `cma-dispatcher-ca`. The last command deletes the local `tls.key`.